**Following `echo.abcd1234.tunnel.anthropic.com` to its upstream**

Take the hostname `echo.abcd1234.tunnel.anthropic.com` arriving at the proxy of a Claude Platform MCP tunnel (research preview). The proxy removes the domain suffix, is left with `echo`, and finds the entry `echo: http://hello-mcp:9000`. That entry belongs to a flat subdomain-to-URL map, never a list, called `routes`. The suffix to remove has to be configured in `config/mcp-proxy.yaml` as well, through the required field `tunnel_domain`.